**From a Slack bug report to a draft pull request**

An engineering team whose bug reports arrive in Slack can turn them into proposed code changes by posting a prompt where the report was made. The same helper can try to reproduce an issue, keep watch over a bug channel, trace a failure to its root cause, or follow a pull request through CI to a green result. The product that does this is Claude Tag, addressed in Slack as `@Claude`, and it depends on the channel having a code connection like GitHub.